**My passphrase-protected SSH key clones fine when I run git by hand, yet the Claude Code self-hosted runner can't clone with it. What's different?**

By hand you can answer the prompt; the runner never shows one. Its built-in clone and fetch disable prompts, so any credential mechanism must work unattended:

* `GIT_TERMINAL_PROMPT=0` stops git asking for a username or password.
* `BatchMode=yes`, appended to your `GIT_SSH_COMMAND` if you set one, stops SSH asking for a passphrase or host confirmation.
* `GCM_INTERACTIVE=never` stops Git Credential Manager opening a sign-in dialog.

The SSH setting is the one blocking your key. The runner doesn't pass any of these settings into the session's environment. Self-hosted environments are in public beta on Team and Enterprise plans.